An organization invite can be created, read, listed and deleted through the Anthropic Python SDK, but updating one is not among the listed methods. POST /v1/organizations/invites makes an invite and GET /v1/organizations/invites/{invite_id} reads it, each giving an `OrganizationInvite`. GET /v1/organizations/invites gives `SyncPage[OrganizationInvite]`, and DELETE /v1/organizations/invites/{invite_id} gives `InviteDeleteResponse`. In that order, the four methods are `create`, `retrieve`, `list` and `delete` on `client.organization.invites`.

```python
# client: SDK client; params: request parameters
invites = client.organization.invites.list(**params)    # SyncPage[OrganizationInvite]
result = client.organization.invites.delete(invite_id)  # InviteDeleteResponse
```